Every link in a scholarship directory has to lead to a live page. The developer lets an agent compile the directory and writes a success criterion telling the automatic checker to open each link and confirm the deadline shown there.

That criterion cannot be checked that way in Claude Managed Agents. The outcome grader, which assesses a session's outcome, runs without the web tools: it has neither `web_search` nor `web_fetch`. Enabling those tools in `agent_toolset_20260401`, or widening their `allowed_domains`, affects the agents doing the work and gives the grader no web access.

Live checks belong with an agent that has `web_fetch` enabled. The developer has that agent open each link and record what it found in the directory, then rewrites the criterion around things that need no browsing, such as every entry listing a URL and a quoted deadline.